Host minutes are the billing unit for Zoom Meeting SDK in the billing table of the Zoom plugin's minutes-calculation guide, part of the anthropics/knowledge-work-plugins repository. The table describes the calculation as "Based on meeting duration, not participant count". This sets Meeting SDK apart from Video SDK, which the same table lists as billed in participant-minutes, meaning the sum of every participant's session duration.